**Q: Who facilitates the MCP Scientific Computing Interest Group, and how long has it been around?**

The initial charter of the Scientific Computing Interest Group, a Model Context Protocol (MCP) community group, was dated 2026-08-24. That charter named Cory Kinney as Facilitator for the initial term. Cory Kinney's GitHub handle is @corykinney, at https://github.com/corykinney, and the charter listed no organization for the role. Facilitator was the only leadership role that the initial charter recorded. The group explores use cases for MCP in scientific and engineering workflows, it is open to anyone, and people join through the #scientific-computing-ig channel on the MCP Contributors Discord.